A text-adventure game prints Claude's narration as it streams, and it cares about nothing except the words. Its event loop checks that `event.type` is `content_block_delta`, then that `event.delta.type` is `text_delta`, and finally reads `event.delta.text`. The same checks are pasted into several scene handlers.

The Anthropic TypeScript SDK has a shorter route. `stream.on("text", ...)` hands the listener just the delta string, meaning the newly arrived piece of text, which is simpler than filtering `content_block_delta` events manually.

```typescript
const stream = client.messages.stream({
  model: "claude-opus-5-6",
  max_tokens: 64000,
  messages: [{ role: "user", content: "Describe the cave entrance" }],
});

stream.on("text", (delta) => process.stdout.write(delta));

await stream.finalMessage();
```

Each scene handler shrinks to one listener, and awaiting `finalMessage()` tells the game when the narration from the Claude API has finished.